**Paying the price without losing the message**

It is possible to delete a comment irreversibly and still see the same message on every attestation. That can follow from clearing an attestation on claude.ai's Security posture page under "This attestation may have a comment that couldn't be loaded." The other refusal, about a comment the page no longer shows for the organization, does stop after a clear. The costs there are the hidden comment, gone permanently, and the end of the attestation if it was still in effect.